Enforcement of IP allowlisting, a beta feature for Claude Platform and Claude Enterprise organizations, is a comparison made on every covered request. Anthropic takes the public IP address that the request arrives from, checks it against the organization's list of IP ranges, and denies the request if the address isn't allowed. A single list applies across the entire organization. An organization admin or owner creates it in settings, and the Admin API lets you change it from your own systems.